`auth` is the object that defines a Claude Managed Agents environment-variable vault credential. It holds `type`, `secret_name`, `secret_value` (the real key), `networking`, and the optional `injection_location`. The label, `display_name`, sits beside `auth` at the top level.

```json
{
  "display_name": "Notion API key for sandbox",
  "auth": {
    "type": "environment_variable",
    "secret_name": "NOTION_API_KEY",
    "secret_value": "ntn_your-secret-here",
    "networking": {
      "type": "limited",
      "allowed_hosts": ["api.notion.com"]
    },
    "injection_location": { "header": true, "body": false }
  }
}
```

This credential type is not supported with self-hosted sandboxes.